Supported models for programmatic tool calling, the Claude Platform feature that lets Claude call your tools from code in a code execution container, fall into five families:

- Fable: claude-fable-5-2, claude-fable-5-1, claude-fable-5
- Mythos: claude-mythos-5-2, claude-mythos-5-1, claude-mythos-5, claude-mythos-preview
- Opus: claude-opus-5-6, claude-opus-5-5, claude-opus-5, claude-opus-4-8, claude-opus-4-7, claude-opus-4-6, claude-opus-4-5-20251101
- Sonnet: claude-sonnet-5-6, claude-sonnet-5-5, claude-sonnet-5, claude-sonnet-4-6
- Haiku: claude-haiku-5-5

Claude Haiku 4.5 does not support the feature.